**Troubleshooting: checks for a cloud account link in the Verification Portal**

Use these checks when linking an AWS account, Google Cloud project or Azure subscription to an Anthropic organization in Anthropic's Verification Portal doesn't go as planned.

**Your role covers only one organization.** Linking takes Admin in the Claude Console, or Owner or Primary Owner on a Claude Team or Claude Enterprise plan. Check every organization linked to yours in the portal, since each one requires that role.

**The cloud admin adjusted the setup.** Verification checks for exactly what the portal showed. Have the admin run the setup as displayed, in the account whose ID you entered.

**The attempt is missing on another computer.** The portal begins saving an attempt after you click **I've granted access**, and it keeps it only in that browser. Return to the browser where you clicked the button.

**The Azure subscription has no Claude deployment.** A Claude model has to be deployed in Microsoft Foundry in that subscription before you link it.

**The portal was used from your internal organization, and you offer Enterprise Frontier Safeguards (EFS) to customers.** Two actions can block the link: opening the portal from the internal organization, and switching to it in the portal. Avoid both until that organization is linked to the one that serves your customers.

**The account was linked from the wrong organization.** You can't move it yourself, so contact your account team or Anthropic support. Before future links, read the organization name at the bottom of the portal's sidebar, and click it if you need to select another.